**Share skills with groups capability in Claude**

Share skills with groups is a role capability that matters in Claude organizations that use custom roles. A member's role must have it enabled for that member to share skills, which are packages of specialized knowledge and workflows for Claude. The requirement comes in addition to an owner enabling at least one sharing toggle in Organization settings > Skills. A member who doesn't see the option to share should check with the organization owner.